Reading an existing Zoom Docs document as Markdown requires knowing the document's unique identifier, which is passed as the string parameter `fileId`. That is the only required input, and the call is made under the scope `docs:read:export`. In the Zoom plugin from the anthropics/knowledge-work-plugins repository, this retrieval is handled on the dedicated Zoom Docs MCP server by the tool `get_file_content`.